**What is the Keenable plugin in the Claude marketplace?**

Keenable is a plugin for web search and clean page extraction. According to its listing in the Claude marketplace, it provides both through an MCP server that Keenable hosts. Alongside that connection, the plugin ships skills for two kinds of work: everyday web research, and multi-source research that ends in a cited answer. The first is handled by the skill named keenable-web and the second by keenable-deep-research. The listing also describes the plugin as keyless, meaning that it asks for no signup or API key.